**Q: I'm brand new to Markifact and don't really know how its Google Analytics plugin for Claude expects me to work. Does it come with anything that walks a beginner through it?**

It does. The Google Analytics by Markifact plugin includes a skill named `getting-started`, which is meant for onboarding or for guidance on the plugin's workflow. The skill teaches how to use the Markifact plugin for three things: discovering and running marketing operations, selecting connections and accounts, and working with files. A newcomer who isn't sure how to pick a connection or an account, for instance, has a question that falls within what `getting-started` covers.